**For a saved SSH connection that I deploy to Claude Desktop, which username does it log in with?**

The `sshHost` value in the `sshConfigs` entry of your Claude Code managed settings decides. With a `user@` prefix, Claude Desktop logs in as that username, so this entry logs in as `dev`:

```json
{
  "sshConfigs": [
    {
      "id": "shared-dev-vm",
      "name": "Shared Dev VM",
      "sshHost": "dev@dev.example.com"
    }
  ]
}
```

Without a prefix, Desktop uses the host's `User` value in each person's `~/.ssh/config`. If there is none, it uses that person's local username. Leave the prefix off when the login name should come from each user's own setup. This covers users signed in to Desktop with a Claude account.